Row 9, 11, and 15 placeholders in the Compliance API's daily Security posture check are stand-in records keyed on the security control alone. Row 9 is a stored `accepted_risk` attestation that a passing entry leaves out, row 11 is a `control_failed` attestation your store lacks, and row 15 is an attestation most likely cleared. Flag nothing more for the control while its placeholder is unresolved. Resolve the placeholder when a newer activity arrives, when the endpoint's response shows the attestation, or when two runs in a row fit a different decision-table row.